**How to stream and replay Claude thinking blocks**

These steps apply to a Claude API client that streams responses containing `thinking` blocks, which hold Claude's reasoning, and sends them back in later requests.

1. **Let the SDK assemble the message.** A thinking block has a signature, and a stream includes a `signature_delta` event. The SDK's helper retains that event when it builds the message. Save the signature in full, because a shortened, altered or empty one draws "Invalid `signature` in `thinking` block".

2. **Replay the original block.** Recreating a block without its signature returns `messages.{i}.content.{j}.thinking.signature: Field required`. There is no way to write a thinking block by hand, so the block from the response has to go back.

3. **Handle cut-off responses.** A truncated response can end in thinking. If it becomes the last message of the next request, the API replies "The final block in an assistant message cannot be `thinking`." Either follow it with a `user` message, or remove it and retry with `max_tokens` raised.

4. **Place cache breakpoints past the thinking.** Attaching `cache_control` to a thinking block fails with `messages.{i}.content.{j}.thinking.cache_control: Extra inputs are not permitted`. A breakpoint on a later block caches the earlier thinking too.

5. **Preserve async tool calls across compaction.** When such a call was running during compaction at a token threshold, leave it and its latest result unchanged in `messages` (C# and Go: `Messages`), and deliver later results in new blocks. Editing or deleting the call can trigger `The block is bound to a different conversation`.